Shortening the slowest tasks in a Claude API workload can be paid for in lost answers or in money. Cutting off long-running work loses the answer each time the stop fires, which is the cost of using a limit. Making a second attempt means paying for it on each task that reaches the deadline, and that technique is called hedging. Weigh those two costs against the time saved before adopting either.